An insurer is piloting a claims-triage tool built on Claude and has created an Amazon S3 bucket for it. Its cloud team treats pilot resources as temporary and plans to clear them out later. The tool's developer assumes she could simply remove the bucket's entry on her side when that happens.

That assumption fails under Enterprise Frontier Safeguards (EFS) on Claude Platform. Once a workspace uses a customer's bucket, the platform can't delete that bucket's storage destination. The insurer should therefore plan to keep three things: the bucket itself, any key of its own, and Anthropic's access to both. The developer should raise this with the insurer's cloud team before the linked workspace starts using the bucket, so that the bucket, key and access are left out of routine cleanup.